**The 750k-word rule of thumb is out of date**

Developers who remember 1M tokens as about 750k words are recalling models from before the tokenizer introduced with Claude Opus 4.7. On that current tokenizer, the estimate drops to roughly 555k words, equivalent to around 2.5M Unicode characters. The smaller figure is the one to plan with when filling the 1M token context window of Claude Haiku 5.5.